**Troubleshooting GitHub repository mounts in Claude Managed Agents (beta)**

The entries below cover sessions that mount a `github_repository` resource, a GitHub repository cloned into the session sandbox, or whose agent declares the GitHub MCP server.

*Symptom: `invalid_request_error` on the repository URL.* The `url` field accepts one shape only, `https://github.com/<owner>/<repo>`. Remove any trailing `.git`, and replace an SSH address with the HTTPS form. Every other form is rejected.

*Symptom: a 400 error when creating the session.* Look at the environment type. In a `limited` environment, the platform compares each MCP server the agent declares against `allowed_hosts`, and a missing host stops session creation. Add the host, or set `allow_mcp_servers` to `true` in the environment's networking to disable the comparison. SDK spellings vary: the host list is `allowedHosts` in Java and PHP and `AllowedHosts` in C# and Go. The flag is `allowMcpServers` in Java, `allowMCPServers` in PHP, `AllowMcpServers` in C#, and `AllowMCPServers` in Go.

*Symptom: the session exists but the repository did not clone.* A private repository needs an `authorization_token`. Omitting it does not block session creation; the clone fails afterward.

*Symptom: commits succeed but `git push` fails.* This happens with a public repository mounted with no token. Cloning and local commits work, while pushing needs the token.

*Symptom: a skill added to the repository mid-session is not picked up.* Skills in the root `.claude/skills` directory are discovered a single time per session, from whatever state was checked out when the session began.